After renaming repositories, a developer at a planetarium-software company reasons that any successful update brings Claude's saved names up to date, so a small cleanup request should do.

Not every request has that effect. In the Claude Tag API (beta, Claude Enterprise organizations only), a Bundle stores each repository's name as of the last change to the list that holds it. This stored name affects when the API accepts a former name, which can grant access to a different repository that took it.

These Update Bundle Repositories requests leave stored names as they were:

- a request that changes nothing
- a request that only removes entries, if the organization stores data outside the US
- a request that only removes entries, if the organization uses, might use, or couldn't be checked for a customer-managed encryption key (CMEK)

Reads don't reveal the difference, since they show GitHub's current names.